Python developers can give Claude a tool without writing its JSON schema by hand. A function with type hints and a docstring, including an `Args:` entry for each parameter, holds what the Anthropic Python SDK needs to derive the schema.

```python
import json
from anthropic import Anthropic, beta_tool

@beta_tool
def get_weather(location: str, unit: str = "fahrenheit") -> str:
    """Get the current weather in a given location.

    Args:
        location: The city and state, e.g. San Francisco, CA
        unit: Temperature unit, either 'celsius' or 'fahrenheit'
    """
    return json.dumps({"temperature": "20°C", "condition": "Sunny"})
```

The piece that reads the arguments and docstring is the `@beta_tool` decorator, used with the beta tool runner.